Midweek, a finance director asks Nora to cut how much each policy researcher can spend in Claude for government. Nora assumes the change will wait for a fresh period, so she plans to make it without telling anyone.

The researchers are on a self-managed seat tier, a bundle of allowed Claude models and spend limits that her organization created. As an organization owner, she edits it by going to **People > Tiers**, opening the tier, and using its **Edit** form. Her assumption is wrong, though. Changes to spend limits and allowed models take effect immediately for every user on the tier. A researcher who is already over the new, lower limit will be blocked on their next request and stays blocked until the limit resets. Nora should expect heavy users to be stopped right away when she chooses the amount and the timing.